The CLI / Claude Code surface is what the QuickDesign skill calls the canonical path for power users, and on it every existing rule of the skill applies as written. QuickDesign also offers an MCP path, a remote server that clients such as claude.ai connect to with no local binary. The skill describes that second path as a strict subset of capabilities, meant for users who can't or won't install the CLI.